**Q: Which OpenSSL settings should a self-made certificate authority use for a Claude Enterprise MCP tunnel ("Your own CA" option)?**

Create a CA for this tunnel only, in a new, empty directory. It uses an EC `secp384r1` key, SHA-384, and a lifetime of 1825 days:

```bash
(umask 077; openssl req -x509 -newkey ec -pkeyopt ec_paramgen_curve:secp384r1 \
  -pkeyopt ec_param_enc:named_curve -nodes -sha384 -days 1825 -keyout ca.key -out ca.crt \
  -config <(printf '%s\n' '[req]' prompt=no distinguished_name=dn x509_extensions=ca \
    '[dn]' 'CN=MCP Tunnel CA' '[ca]' basicConstraints=critical,CA:TRUE,pathlen:0 \
    keyUsage=critical,keyCertSign,cRLSign subjectKeyIdentifier=hash))
```

Next, work with an Owner to add the CA to the tunnel. Keep your company CA out of the deployment: this option places the CA key there, and anyone who can read `data/` on Docker Compose, or the namespace's Secrets on Kubernetes, can read that key.